**Claude Design**

Claude Design lays out screens, flows, prototypes and visuals as artboards in the user's design system, and those artboards can be edited by hand. It is a kind of artifact, a work product made in a Claude conversation. There are three ways to start it: from a conversation, from the list of artifacts, or from Design in the sidebar for those who have that entry. On an Enterprise plan, an organization Owner decides which artifact kinds are on.